**Worked example: preparing a sale with Google Merchant Center by Markifact**

Suppose an online shop that sells garden tools is preparing a sale and uses the Google Merchant Center by Markifact plugin in Claude. The owner has five jobs: add a new spade, correct a product title, remove a discontinued rake, set up a promotion, and revise delivery times. Two of the plugin's skills cover all five.

The spade, the title and the rake are product jobs, so they go to `google-merchant-center-products`, the skill that adds, updates and removes Google Merchant Center products. A title is one kind of product data that it handles; prices, availability and identifiers are others. If the owner also needed to adjust regional or local inventory, the same skill would apply.

The promotion and the delivery times go to `google-merchant-center-promotions-shipping`, which manages promotions, shipping and returns. It is meant both for setting up promotions and for checking them, so the owner can use it to check the new offer as well. Shipping rates, return policies and regions sit with this skill too.

Each of the five jobs alters the account, and Markifact's listing states that every change waits for the user's approval. The listing says that updating products, promotions and shipping is only part of what Markifact's Google Merchant Center MCP (Model Context Protocol) integration does. It also finds disapproved products and reports on product performance, price benchmarks and best sellers.